**Curious about the plumbing: when Claude Tag queries Snowflake, where does the access token get attached to the request? Inside the sandbox?**

Outside it. For the Claude Tag Snowflake connector, a component called the Agent Proxy injects the credential at the network boundary, which sits outside the sandbox. The credential in question is the Snowflake programmatic access token that an admin entered in the connect form, generated for the dedicated Snowflake user created for Claude.

So when Claude calls Snowflake's HTTP API at your account's host, the token is added by the Agent Proxy at the network boundary, not from within the sandbox. It's Claude's own credential throughout, never a member's personal one.